Priya leads a platform team and has to estimate how much work a protocol change will cost her internal chat client. She heard that the error number for a missing file in the Model Context Protocol (MCP) moved, and she fears a breaking release. Her client already talks to servers built with several SDKs and shows the same failure notice for every error.

The proposal in question is SEP-2164, created 2026-01-28, which moved the resource-not-found code from `-32002` to `-32602`. It judged the practical impact on MCP clients to be minimal. Its reasoning: SDKs were already inconsistent, so any client robust enough to work across them either handled multiple error codes or treated all errors generically. Priya's client fits the second case. If it later needs to single out missing resources, SEP-2164 says clients SHOULD accept both `-32602` and `-32002` during the transition.